**What's the exact Python payload for giving a Claude Managed Agents session a goal plus grading criteria?**

That feature is called an outcome, and you set it with a `user.define_outcome` event. The `description` states the deliverable, and `rubric` is an object of type `text` whose `content` is a string:

```python
STARTER_RUBRIC = """# Report rubric
- Output is a single `report.md` in /mnt/session/outputs/
- Every claim cites a source URL
"""

client.beta.sessions.events.send(
    session_id=session.id,
    events=[
        {
            "type": "user.define_outcome",
            "description": "Write a competitor-pricing report as report.md",
            "rubric": {"type": "text", "content": STARTER_RUBRIC},
            "max_iterations": 5,
        }
    ],
)
```

The harness grades each iteration against the rubric, and the agent revises until it passes. This event replaces the kickoff `user.message`. Since this pricing job reads live data, its agent needs `web_search` and `web_fetch` enabled.